"Pin to sidebar" pins an interactive connector, a connector that displays a live app in Claude, to the user's sidebar. To use it, hover over the library in the sidebar, click "+" and select "Pin to sidebar." Some Free accounts don't have the "+," and health and banking apps can't be pinned yet. Pins are saved per browser, so one added on the web doesn't appear in Claude Desktop. Pinning is rolling out on the web and in Claude Desktop to accounts with the new Claude experience and isn't available on Claude Mobile yet.